The sector-overview skill, found in the market-researcher plugin of Anthropic's anthropics/financial-services repository, lays out its workflow in six numbered steps. Step 1 is Define Scope, Step 2 is Market Overview and Step 3 is Competitive Landscape. Step 4 covers Valuation Context, Step 5 covers Investment Implications, and Step 6 is Output, where the industry report is assembled into its final files.